**Q: Say one particular officer has to sign a contract the board is approving. How does the `/written-consent` skill want that officer and the contract dealt with in the consent?**

The drafting notes of the `/written-consent` skill, in the corporate-legal plugin of Anthropic's claude-for-legal repository, address both points. On signatories, they say not to write just "officers" when a specific officer needs authority for a specific thing; that officer should be named. On documents, they say that a document being approved should be attached as an exhibit and referenced in the resolution. The notes give the reason this way: "The consent is only as useful as its specificity." In your case, Claude is to name the signing officer and refer to the contract as an attached exhibit.